A fintech developer uses Claude Code on the web, and his cloud environment's setup script has to pull packages from the company's own registry, which needs credentials. His sessions also connect to an aging internal server.

Claude Code 2.1.353 added `with-network-secrets` for cloud environment setup scripts. Putting it before a command lets that command use the environment's network secrets, and a company's own registry is the example that the changelog gives. He places it in front of his install command.

The old server needs a check. The same release deprecated connections from cloud sessions to servers that support only DSA or the original Diffie-Hellman. Those connections end on or after January 4, 2027, so such servers should be updated by then.